**Missing arguments in a Zoom MCP tool call**

Leaving out a required parameter when calling a Zoom MCP tool, or hitting a server-side call handling failure, results in the same protocol error. For both causes, the Zoom plugin's MCP error reference in anthropics/knowledge-work-plugins advises comparing the required arguments with the live schema and retrying. The error in question carries the code `-32603` and the message `Call handle error`.